**`anthropic_beta_deployment` is archived, alone or with its agent**

`anthropic_beta_deployment`, the Anthropic Terraform provider's beta resource for a scheduled Claude Managed Agents deployment, is archived permanently by `terraform destroy`, and its schedule ends. It is also archived when the `anthropic_beta_agent` it belongs to is destroyed, since that agent is permanently archived together with its deployments. Move a deployment to a new agent first if it should survive. Some provider resources have deletion protection, on by default, and while it's on `terraform destroy` stops with an error.